**Comparison: US and non-US businesses under tax-season-organizer**

The tax-season-organizer skill in Anthropic's Small Business plugin treats a business differently according to its country, because everything the skill calculates or compiles belongs to US federal tax: self-employment tax, the federal bracket table, and the 1099-NEC and W-9 forms. The country check is Step 0 and precedes the choice of mode. Claude is told to look up `Country` in the `## Business context` block and to ask the owner when no value is there.

| | US business | Non-US business |
|---|---|---|
| After the country check | Claude determines the mode | Claude explains in one line and stops the US math |
| Quarterly estimate | Built from year-to-date net income in the ledger | Not run |
| Year-end 1099 prep | Ledger, PayPal and Stripe are scanned for contractors paid USD 600 or more | Not run |
| What the accountant receives | An estimate, or a 1099-NEC candidate list with an action list of records missing a W-9 or EIN | A closed-books packet, through an offer of `/close-month` for the periods in scope |

The skill supplies sample wording for a UK owner: "The quarterly-estimate and 1099 paths here are built for US federal tax. Your books are in the UK, so I'll get your closed-books packet ready for your accountant instead of a US estimate." Two shortcuts are ruled out. Claude may not run a US calculation on a non-US business, and it may not present a US calculation under the label of a generic estimate.

The skill also sets a currency rule. Each amount in the output is given in the business's currency code, and the USD 600 contractor line is identified as US law.